**How many eval failures a job tolerates**

A single failing eval is enough to fail a job whose last command tests the failure counter against zero:

```bash
[ "$failed" -eq 0 ]
```

Here an eval is a prompt for Claude Code plus the checks that grade the run, and `failed` counts the evals that did not pass. Teams with a suite of 20 to 50 evals are free to require less than a perfect score. The all-must-pass rule is simply the pass threshold chosen for the example workflow in Claude Academy's AI-native SDLC playbook.